Even a default value for a sampling parameter is refused by Claude Sonnet 5 when the request uses Claude API version `2026-10-21`; outside that version, the rejection covers non-default values. Thinking needs no setup on this model, since leaving out `thinking` gives adaptive thinking. A hand-set budget through `budget_tokens` no longer exists here. The setting that Claude Sonnet 5 does support, at `low`, `medium`, `high`, `xhigh` or `max`, is `effort`.